**Q: Signed in to claude.ai from the terminal, but my `auth_success` hook never ran. Why?**

One explanation is that Claude Code couldn't save your credentials. The `Notification` hook type `auth_success` fires when authentication completes. However, if a claude.ai sign-in from a terminal session completes and Claude Code can't write the new credentials to its credential storage, a different type, `auth_storage_failure`, fires in place of `auth_success`. You get one or the other for that sign-in, so a hook matched only on `auth_success` stays silent.

Add a second `Notification` entry with the matcher `auth_storage_failure` to catch this case. That type requires Claude Code v2.1.288 or later.